Before any material reaches Claude, direct identifiers and the most sensitive content are screened out and redacted, and a human was kept in every loop that mattered. A formal privacy impact assessment recorded the data arrangements, including that inputs and outputs are deleted after a default retention period for abuse detection and that the organization's Enterprise commercial terms bar using customer data to train the models. This is how Nayid Orozco described data protection and human oversight at Prosper Global, a global humanitarian organization.